**Who writes the little summary titles on Claude Code sessions I never named? And why do my scripted runs not have one?**

Claude Code generates them. For a session you don't name, it sends a background request to the small/fast model, normally a Haiku-class model, which writes a short summary of your first prompt. That generated title works as a resume handle, so you can pass it to `claude --resume` or `/resume` like a name you set yourself.

Two cases go without it. A `claude -p` run started directly from a shell or script gets no generated title, which explains your scripts. Setting the environment variable `CLAUDE_CODE_DISABLE_TERMINAL_TITLE` to `1` also stops terminal sessions and Agent SDK sessions from receiving one.